Fixing `model_binding_mismatch`, the preserved-thinking result for a model that cannot read earlier `thinking` blocks on the Claude API, takes one rule and one decision. The rule is to send identical `messages` to every model, with a single exception: `role: "system"` messages are left out for a model that rejects them. The decision concerns routing. The conversation can be pinned to the model that produced the thinking, or the team can accept that turns served by the older model proceed without the newer model's reasoning.